The grant in workload authorization grants (WAG, beta) is a JSON Web Token (JWT) with a short lifetime. A self-hosted Claude Managed Agents server signs it, and the identity it carries is the agent's, not a user's. After signing, the server takes the grant to the authorization server protecting the MCP server and exchanges it there for an OAuth access token.